**Who sets the data handling rules when Google serves Claude, and what does "Covered Model" mean for me in practice?**

For Claude Models on Google Cloud (Google managed), Google Cloud governs data handling. Covered Models, a group that includes Claude Opus 5.6, add a condition: they require 30-day data retention unless you qualify to use them with zero data retention. Your account team can tell you whether you qualify.

How you satisfy the requirement depends on the model. With Claude Opus 5.6, you turn on data sharing, which gives Anthropic access to your prompts to that model and its responses. With any other Covered Model, open that model's page from Google Cloud's "Anthropic's Claude on Google Cloud models" documentation and follow the steps there to enable it.